**Q: How is Claude Platform structured? I've built on LLM APIs before and want to know what sits above the raw endpoint.**

Claude Platform gives developers access to the Claude API to build AI-enabled products, services and agents, and Anthropic describes it in three layers. Primitives are the building blocks for integrating Claude, including the Messages API and tools, with full control over every layer. Harnesses and infrastructure cover what is needed to ship production-grade agents, and Claude Managed Agents belongs here. The operating system is the set of controls for deploying and managing agents across an organization, including authorization, governance and observability. Above the Messages API, then, sit the agent infrastructure and the organization-wide controls.